**Q: I'm new to this. Our collector gets spans named `agent.subagent_stream` from Claude for PowerPoint and Word. What are they?**

Each one is a model request made outside the main conversation. The Claude for M365 add-in emits one `agent.subagent_stream` span (SpanKind `CLIENT`) per request from:

- the visual check of a slide or a document
- a PowerPoint slide worker, which helps build several slides at once
- the check behind Word's `explain_edits` tool

A request that completes carries `model`, `input_tokens` and `output_tokens`. Whether it also has `max_tokens`, `cache_read_tokens`, `cache_creation_tokens` or `stop_reason` depends on the tool. On failure, `error.name` holds the exception class name.

Custom OpenTelemetry collectors are available to Claude Enterprise organizations and direct-provider deployments; slide workers run only with a Claude account sign-in.